**Q: Writing legal drafting rules in plain English sounds risky to me. Wouldn't a model lose track of them partway through? How did that go for EvenUp?**

EvenUp's Principal Machine Learning Engineer, Emre Yamangil, named that exact condition. In EvenUp's AI Drafts product, Claude Sonnet writes each section of a personal injury document while following state-by-state rules and conventions expressed in plain English instead of code. "That only works if the model obeys the fortieth instruction, buried deep in a long document, as faithfully as the first," Yamangil said. "Claude did." The judgment is his, drawn from EvenUp's setup, in which Sonnet wrote the sections and Claude Opus 4.8 handled the deepest reasoning. Anthropic's EvenUp case study doesn't give a Sonnet version number.